A QA tester at an events agency, Tomás, needs to try his bot once as the one in charge of a video session and once as an ordinary attendee. He searches the command line for a switch and finds none.

In the Zoom plugin's Video SDK Linux session-join example, the role lives inside the JWT, the signed token handed to the bot. Its `role_type` claim is `1` for host and `0` for participant. Tomás generates two tokens, for instance with the example's Python function, and passes the matching one:

```python
generate_video_sdk_jwt(SDK_KEY, SDK_SECRET, SESSION_NAME, role_type=1)
```

```bash
# Test as host (role_type=1 in JWT)
./ZoomVideoSDKBot "host-session" "Host Bot" "$HOST_JWT_TOKEN"

# Test as participant (role_type=0 in JWT)
./ZoomVideoSDKBot "join-session" "Participant Bot" "$PARTICIPANT_JWT_TOKEN"
```